**Confirming that a GitHub token works**

After passing a GitHub personal access token to the remote GitHub Model Context Protocol (MCP) server, a provider of GitHub tools for agents, you can check the token by printing `mcp_servers` from the Claude Agent SDK's system init message. The server's entry may say `pending` when Claude Code holds a cached tool list for it. The `status` value that confirms a working token is `connected`.